A veterinary clinic's software does two jobs with Claude. Reception staff want a one-line appointment reminder quickly or not at all, while vets watch discharge instructions appear word by word and want to know if the text stops arriving. One shared limit cannot serve both.

The Anthropic TypeScript SDK keeps two clocks. `timeout` caps the length of each attempt and defaults to 10 minutes. `streamIdleTimeout` governs a stream that has already begun, failing it after a stretch with no data; its default is 5 minutes, and `null` removes it. Both take milliseconds, and either can be set on the client or on one request.

```typescript
const client = new Anthropic({
  timeout: 30 * 1000, // each attempt
  streamIdleTimeout: 2 * 60 * 1000 // silence on a started stream
});
```

For idle limits longer than 5 minutes on Node.js, the built-in `fetch` has its own 5-minute limit, which must be raised as well.